**Q: I assumed AgentPhone's numbers are limited to the US and Canada. Is that right, and which tools handle them?**

That is right: the numbers that the AgentPhone connector offers are US and Canada numbers. AgentPhone is listed in the Claude marketplace and gives AI agents their own phone line. Its phone-number capability lets an agent buy, list, attach and manage those numbers. The tools for this include `buy_number`, `list_numbers`, `attach_number` and `detach_number`. A dedicated number can be bought on the fly, either by the agent or by you in Claude, and it can then be used for messages and voice calls.